Dana has pointed her Claude apps gateway at Amazon Bedrock in AWS GovCloud (US) and wants developers offered only the models she has picked. The gateway's built-in catalog uses `us.` inference profiles, while GovCloud calls for `us-gov.` ones.

The `models` block in `gateway.yaml` handles this. She lists each model she serves and puts its `us-gov.` profile in the `upstream_model` field, keyed by the upstream's name. Her upstream has no `name` field, so the key is `bedrock`:

```yaml
    upstream_model:
      bedrock: us-gov.anthropic.claude-sonnet-5
```

Next she sets `auto_include_builtin_models: false`, which exposes only the models she listed. She also checks that her list includes Claude Code's default model and its Haiku model for background tasks, since leaving either out requires adding a policy.